**Choosing where the hook input appears in a prompt**

To control the spot where the event's JSON input lands in the text that a Claude Code prompt hook sends to the LLM, mark that spot with `$ARGUMENTS`. Omitting the marker does not lose the data, because Claude Code then adds the input JSON to the end of your text. The text itself belongs in `prompt`, which is one of the hook's two mandatory fields. The other is `type`, and its value has to be `"prompt"`.

```json
{
  "type": "prompt",
  "prompt": "You are evaluating whether Claude should stop working. Context: $ARGUMENTS"
}
```